Who decides how much the Claude API can be used, and at what level? The answer has two parts. For the organization as a whole, the API enforces limits configured by the service, known as service-configured limits. For the workspaces that belong to the organization, the organization can add limits of its own choosing, and these are called user-configurable limits. Setting them is a possibility the platform offers on top of the organization-level enforcement.